The chief of staff at a staffing agency learns that a manager's AI proposal looks set to be blocked. He is not a lawyer, has not talked to one, and expects the manager to argue.

The ai-governance-legal plugin's use-case-triage skill (anthropics/claude-for-legal) addresses this moment. When the user's Role is Non-lawyer and no attorney has reviewed a pending NOT APPROVED result, the skill has Claude generate a 1-page brief to bring to one. It covers:

- the use case and its scope
- the specific red line (automatic-no position) or use case registry entry that blocks it
- what a narrower version could look like that might clear the elevated governance tier, if anything
- what the business will likely ask the attorney for
- the three questions to ask the attorney before accepting the no

The skill provides this because wrongly rejecting a use case is also a consequential error.